The install name appears throughout troubleshooting commands for Claude Enterprise MCP tunnels. Unless a step says otherwise, Helm commands assume the name `mcp-tunnel` and the file `values.yaml`. An install created under another name uses that name in place of `mcp-tunnel` in every step and command. Argo CD and `kubectl apply`, Kustomize included, follow the Helm instructions wherever they have none of their own.